Telling a message loop issue apart from a logic issue in a Zoom Windows Meeting SDK application comes down to whether the SDK's callbacks run at all. The Zoom plugin's troubleshooting checklist reads a breakpoint that never triggers as a message loop issue, and a breakpoint that triggers while the code is wrong as a logic issue. A print statement in the callback also confirms the call and shows the result code `ret`:

```cpp
std::cout << "[DEBUG] onAuthenticationReturn called! Code: " << ret << std::endl;
```

The two callbacks it names for breakpoints are `onMeetingStatusChanged()` and `onAuthenticationReturn()`.